**Glossary: Five Entries for a Claude Ticket Routing Dashboard**

These entries define terms that appear when a team measures a system in which Claude classifies support tickets and sends them to teams.

**General support metrics.** Ten success criteria that can be useful whether or not a large language model (LLM) does the routing: routing accuracy, time-to-assignment, rerouting rate, first-contact resolution rate, average handling time, customer satisfaction scores, escalation rate, agent productivity, self-service deflection rate and cost per ticket. They complement the LLM-specific criteria, such as classification consistency.

**Self-service deflection rate.** The percentage of potential tickets that self-service options resolve before the routing system receives them. A higher figure indicates effective triage ahead of routing. The target range is 20–30 percent, and top performers deflect 40 percent or more.

**Time-to-assignment.** How long a ticket waits between submission and assignment. Shorter waits generally lead to quicker resolutions and more satisfied customers. An average under 5 minutes is common among best-in-class systems. Many aim for near-instantaneous routing, which is possible with an LLM implementation.

**Routing accuracy.** How often a ticket reaches the appropriate team or individual on the first try, typically given as correctly routed tickets out of total tickets. Industry benchmarks often aim for 90–95 percent, although the complexity of the support structure can change that range.

**First-contact resolution rate.** The percentage of tickets that are resolved during the first interaction with the customer. Higher rates point to efficient routing and to support teams that are well prepared. Benchmarks in the industry typically run from 70 to 75 percent, while top performers resolve 80 percent or more at first contact.